**I'm not a designer. What should I say to Claude Design to get something useful?**

Design experience isn't required, but specifics help. A good Claude Design prompt covers four things: the goal (what you're building), the layout (how the pieces are arranged), the content (what information to show) and the audience (who will use it). One prompt that works well is "Create a dashboard showing monthly revenue with filters for region and product line." If Claude needs more information, it asks clarifying questions.